Who takes over a case when a law clinic's students turn over is decided by the professor. The legal-clinic plugin in Anthropic's claude-for-legal repository states the division of labor this way: "Professor assigns. Skill records what the assignment is; doesn't pick." The skill in question is `/semester-handoff`, which writes the professor's choice of incoming student into its handoff documents and makes no such choice itself.